The file that a port-logistics firm's PKI administrator hands over contains four concatenated certificates. The developer who asked for "our authority's certificate" needs to know whether it can be registered as it is for the link to an internal MCP server.

It cannot, because MCP tunnels on Claude Platform (research preview) take one certificate per upload. For teams issuing through their own PKI, the CA certificate must meet these conditions:

- It is a single PEM-encoded certificate of up to 8 kB.
- `BasicConstraints` is present with `CA:TRUE` and marked critical.
- `SubjectKeyIdentifier` is present.
- `KeyUsage` includes `keyCertSign`.
- It is within its validity period.
- Its key is RSA 2048-bit or larger, or ECDSA P-256 or larger, with a SHA-256 or stronger signature.

The developer extracts the CA that will directly sign the server certificate and uploads it with `POST /v1/tunnels/{tunnel_id}/certificates`.